**`tab_id` in the Claude API beta browser toolset**

`tab_id` is an optional input field of the `find`, `form_input` and `get_page_text` actions in the Claude API's beta browser toolset. It accepts a string or null and names the browser tab that the action operates on. When the field is omitted, the action defaults to the active tab.

```json
{
  "query": "search bar",
  "tab_id": "example_tab"
}
```